The CoCounsel Legal connector, which brings Thomson Reuters CoCounsel Legal into Claude, has three prerequisites. A user needs a CoCounsel Legal license. The user must also have switched to the next generation of CoCounsel. Finally, a Thomson Reuters Account is required. The connector's Claude marketplace listing states all three conditions together, so a license alone does not meet the requirements for using it.